An instructional designer has several agents planning a course together, and he dislikes staring at a blank screen until the finished plan appears. He wants to read what each helper is writing while it writes, and to have a way of controlling cost agent by agent.

The Claude Managed Agents notebook `CMA_watch_subagents_live.ipynb`, in the anthropics/claude-cookbooks repository, builds a curriculum-planning team that can be watched in real time. Per-thread `event_deltas` make subagent text stream live, and per-agent model `effort` serves as a cost lever. The notebook also covers `initial_events` on session create and versionless `agents.update`.

It builds on the shapes of `CMA_coordinate_specialist_team.ipynb`, the notebook where a coordinator runs specialists through the `multiagent` config, so that one is useful background if those shapes are new to him.